Whether catching more positives (recall) is worth extra wrong flags (lower precision, a higher false-positive rate) is a decision for the owner of a Claude app. Making it requires seeing the tradeoff in the eval results. The report layout that exposes it assigns a separate column to every metric from the confusion matrix, the table of true labels against predicted ones.